A developer building a recipe-costing service wants each session to know its success criteria. He scans the arguments of the session creation call for a place to put the goal and the checklist, and finds no such parameter.

He is looking for an outcome in Claude Managed Agents (beta), a task with a rubric that a grader scores against. Outcomes are not a field on `sessions.create()`. They arrive as an event: create a normal session, then send it `user.define_outcome`. With the Python SDK:

```python
session = client.beta.sessions.create(
    agent=AGENT_ID,
    environment_id=ENVIRONMENT_ID,
    title="Menu costing",
)

client.beta.sessions.events.send(
    session_id=session.id,
    events=[
        {
            "type": "user.define_outcome",
            "description": "Build a menu costing sheet in .xlsx",
            "rubric": {"type": "text", "content": RUBRIC_MD},
        }
    ],
)
```

The goal goes in the event's `description`, and the checklist goes in its `rubric` as Markdown.